Kling 3 Pro has subtitle and music defaults that are less aggressive than Seedance's, according to the QuickDesign skill for @quickdesign/cli. The skill does not treat that as a guarantee, and it still advises adding two short lines to Kling 3 Pro prompts to be safe, one against background music and one against on-screen subtitles:

```
No music score.
No subtitles.
```